Priya, who runs operations at a twelve-person startup, wants an assistant that can check what the hiring market looks like for a given job and suggest how to fill it. She would like a worked example before writing her own.

Anthropic's `anthropics/claude-cookbooks` repository on GitHub has one. Its chief of staff agent example, among the recipes for the Claude Agent SDK, defines a command called `talent-scan`. The file is at:

```
claude_agent_sdk/chief_of_staff_agent/.claude/commands/talent-scan.md
```

The file states the command's purpose in one line: "Scan the talent market for specific roles and provide hiring recommendations." That covers both halves of Priya's need, a look at the market for particular roles and advice on hiring. To read it, she can clone the repository and open that path:

```
git clone https://github.com/anthropics/claude-cookbooks.git
```